**Q: How much can two cache breakpoints really change a multi-turn bill?**

They cut cost per task by 72% in one Anthropic measurement on the Claude API. A cache breakpoint marks where a reusable prompt prefix ends. The test used tau2-bench retail, a 114-task conversational agent benchmark whose public harness sends the whole conversation uncached on every turn. On September 8, 2026, Anthropic ran Claude Sonnet 5 at default effort three times each way, toggling only two breakpoints: one on the system prompt and one on the latest message. Cost per task fell from $0.223 to $0.062 USD, counting the agent's and simulated user's tokens at list prices. Pass rate moved from 79.2% to 76.0%, a change too small to measure at that sample size. Claude Sonnet 5 is an earlier model.